# Exercises with solutions: a small eval for Claude API cost levers

A tradeoff lever (effort, budgets or model choice) needs eval evidence before it is applied, and a minimal eval is the cheapest way to get it. The dollar figure below is assumed for the arithmetic.

**Exercise 1.** You have 24 real requests from production logs, three effort settings to compare, and a baseline cost of $0.05 per task. Estimate the spend.

*Solution.* The estimate is inputs × configs × baseline cost per task: 24 × 3 × $0.05 = $3.60 for one pass. An effort sweep runs several trials of each configuration, so three trials bring it to $10.80. Get approval before running. The set size is suitable, since about 20-30 requests, logged or hand-written, are enough for per-lever decisions. Freeze them so that every configuration receives identical inputs.

**Exercise 2.** The outputs are JSON with required fields. Should a model grade them?

*Solution.* No. An automated checker that validates the JSON and looks for the fields is cheaper. Golden answers to diff against and a short rubric scored by a person are also tried first. A model-graded judge is API spend that needs approval, and it is acceptable only when nothing cheaper exists.

**Exercise 3.** How many times is the runner script invoked for one pass?

*Solution.* Three, once per configuration. Each invocation stores every output with its `response.usage` and reports pass rate and cost per task. The sweep is a loop over those invocations.

**Exercise 4.** The same inputs are reused to test prompt caching, and the measured cost rises. What should be checked?

*Solution.* Whether the cache was warm. Cache writes cost 1.25x, and a test made up mostly of writes shows a regression that is not real. Send the requests sequentially and measure from the second one on.